# Waiting less: the elapsed-time clock and fast mode

Claude Platform offers two quite different ways to shorten an agent's run. One asks the model to hurry and tends to lower the bill. The other buys faster token generation and raises the per-token price.

## Asking the agent to hurry

This technique has two parts. The developer tells the agent that time matters, and then shows it the elapsed time on every request. The time-matters message can go in the first `user` message or in the system prompt. Working code is in the Claude Cookbook recipe "Multi-agent teams under latency pressure and budgets", which applies both parts to a team of agents.

Anthropic measured the technique on DRACO, a benchmark of research tasks, with a single Claude Opus 5.5 agent at `medium` effort. On the median task, time fell by 47% and cost by 60%. The agent's average score was 4.1 points lower. Because some quality can be lost, the score should be checked on your own tasks before the changes are adopted.

## Paying for speed

Fast mode is available on Claude Fable 5.2 and Claude Opus 5.5 and is requested with this setting:

```
speed: "fast"
```

It delivers up to 2.5x higher output tokens per second, billed at twice the standard token prices. Changing speed partway through a conversation misses the prompt cache, so a conversation that relies on cached context should keep one speed throughout.

## What each one costs

| Approach | What you give up |
| --- | --- |
| Time-matters message plus elapsed time | Possibly some score (4.1 points on DRACO for Claude Opus 5.5 at `medium`) |
| Fast mode | Twice the standard token prices, and a cache miss if speed is switched mid-conversation |